**Users of my MCP App clicked Always allow, yet Claude keeps asking again. I put the open file's name in the tool description so Claude has context. Could that be related?**

It can be the cause. A saved choice such as **Always allow** is tied to the app tool (a tool your view registers for Claude to call) as you defined it. Claude can request approval again after a change to the tool's name, title, description, or input schema, and also after a change to the server tool that opens the view.

A description that includes the current file name changes with each file. Keep every definition constant and move changing values, like the name of the open file, into the tool's results.